A solo developer asks Claude Fable 5.2 to add a pause menu to his puzzle game. The model fits the menu into the existing file layout, then mentions a broken timer function nearby and leaves it untouched. He wrote all of the code himself and would have welcomed the repair.

His prompt never stated whose code it was, and Claude Fable 5.2 is sensitive to what a prompt says on that point. Anthropic tested the model on small coding tasks with prompts that were silent about ownership. In those tests Claude Fable 5.2 tended to build onto the structure already there, and to report neighboring problems where it could have fixed them. The remedy is a prompt change: say who owns the code. For example, he can write that the game is his own project.